**Destroying a workspace link left the federation rule enabled**

You destroyed the Terraform resource that linked a federation rule to a workspace, and the rule is still enabled there. The Anthropic Terraform provider normally counts one workspace for the rule's own `workspace_id` and one more for each `anthropic_federation_rule_workspace`. An all-workspaces rule, however, is enabled everywhere, so creating or destroying those resources only alters the `workspace_ids` list. The setting responsible is `applies_to_all_workspaces`, and this behavior lasts as long as it is `true`.